**Questions and answers about the Claude Security plugin for Claude Code**

*How does the plugin relate to Claude Security?*
Claude Security is the product that Anthropic hosts for vulnerability detection and patching, and the plugin is the version that works within a Claude Code session. It needs no separate process and no daemon.

*How is it installed?*
Two commands are run in the same session, drawing on the official Anthropic marketplace:

```
/plugin install claude-security@claude-plugins-official
/reload-plugins
```

*What if Claude Code says the marketplace is not found?*
Add the marketplace, then try the installation again:

```
/plugin marketplace add anthropics/claude-plugins-official
```

*Are a quick scan's findings held to a lower standard?*
No. Scans size themselves to their target, and a thorough one covers more ground, but whatever a quick scan reports has passed the same verification bar.

*Why did a run end without scanning?*
An empty target is not scanned, and the run states that there is nothing to scan.

*What gets attention in a large repository?*
The scan concentrates on code an attacker can reach. Tests, fixtures and generated code are treated as background rather than targets, with one exception: a dedicated secrets pass still checks fixtures for real committed keys.

*Does it report flaws in `node_modules`?*
A codebase scan is told to ignore vendored and installed third-party code, such as `node_modules` or a virtual environment, unless the user points the scan at it. It is to read there only to understand the user's own code and to report no finding there. A scan of changes, which reviews a diff, still reviews a change to such code.